Checking a lab panel or a single observation against its reference range, and seeing whether it carries an abnormal flag, is one thing a Claude user can do with their own health record. Reading clinical notes and other documents, and running a full text search over the entire record, is another. Both capabilities are described in the Claude marketplace listing for the Flexpa connector.